**Q: A customer's ZDR application is still under review. Where do their requests go in the meantime?**

They go through your workspace with 30-day retention. A vendor on Claude Platform whose end customers apply to Anthropic for zero data retention (ZDR) needs two workspaces. One has ZDR and carries requests for end customers that Anthropic approved. The other has 30-day retention and carries everyone else's. Until Anthropic approves an end customer, send all of their requests to the models that your Platform Zero Data Retention terms cover through the 30-day workspace. A submitted application doesn't count: on this path, "eligible" means that Anthropic approved the customer.